**What order do I follow to move our S3 bucket to a different KMS key?**

*We wrote our own IAM roles for Claude Platform's Enterprise Frontier Safeguards customer-owned storage. The Amazon S3 bucket is activated, no workspace uses it yet, and we need another key.*

With roles from your own tooling, the sequence in Enterprise Frontier Safeguards (beta) has five steps:

1. Delete the External Storage, which is your bucket's registration in the Admin API.
2. Give every role other than `media-erasure` use of the new key.
3. Edit the new key's policy so Amazon S3 can call `kms:GenerateDataKey`.
4. Point the bucket's default encryption at the new key, using its key ARN.
5. Register the bucket again, then activate it.

Setups with fixed role names, such as `anthropic-efs-ingest`, need a new bucket instead.